Hoping to approve only the repositories whose names begin with `tools-`, a platform engineer named Dana writes `acme-corp/tools-*` as a `repo` value in her company's Claude Code policy. Afterward, developers still can't add any of those plugin marketplaces.

Her pattern is not a valid owner wildcard. In a `github` entry of `strictKnownMarketplaces` or `blockedMarketplaces`, Claude Code (v2.1.223 or later) accepts `*` only when it fills the entire repository-name position, as in `acme-corp/*`. Partial names such as `acme-corp/tools-*`, a wildcard owner such as `*/plugins`, and a bare `*` are treated as invalid and ignored, so they match no repository at all.

Dana can either allow the whole owner or list each repository exactly:

```json
{
  "strictKnownMarketplaces": [
    { "source": "github", "repo": "acme-corp/tools-build" },
    { "source": "github", "repo": "acme-corp/tools-lint" }
  ]
}
```